**Questions and answers: inference location and data in Claude Managed Agents**

*What does `inference_geo` control?*
It pins where model inference runs for sessions on a Claude Managed Agents agent. It does not move where data is stored, and it does not move the sandbox.

*Where is it written?*
It is an optional part of the object form of the agent's `model` field, next to `effort` (`low`, `medium`, `high`, `xhigh` or `max`) and `speed` (`"fast"` exists for Opus 5.5, Opus 5 and Opus 4.8 only).

```json
{"id":"claude-opus-5-5","inference_geo":"global"}
```

The plain string form is `"claude-opus-5-5"`. The response stores an object with `speed: standard` and the model's default `effort` filled in as defaults.

*Does every supported model accept it?*
No. An agent can use any Claude 4.5-family or later model, but `inference_geo` needs Claude 4.6 or later and returns a 400 on older models.

*What other rules apply?*
The values are `"us"`, priced at 1.1×, and `"global"`. An unset value means the workspace's default geo. The chosen value has to be permitted by the workspace's `allowed_inference_geos`. Across a multiagent roster, every pin must match or all must be unset. A single session can set it through an `agent_with_overrides` `model` override.

*What happens when it is changed on the agent itself?*
Each config-changing update mints a new version, counting up from 1, and a no-op update returns the existing version. Passing the current `version` guards against concurrent edits, with a 409 on mismatch. Leaving it out applies the update unconditionally, and the last write wins.

*Is Zero Data Retention available?*
Managed Agents is eligible for neither Zero Data Retention nor a HIPAA BAA, because it is stateful by design. Sessions and files can be deleted anytime.